# Code review: two custom subagents for Claude Code

The pull request adds two subagent definitions under `.claude/agents/`. A subagent is a helper that Claude delegates work to in Claude Code.

**`.claude/agents/link-checker.md`, as submitted**

```markdown
---
name: link-checker
description: Checks links in the docs.
---
Check the links in the docs and report what you find.
```

*Comment 1.* Link checking is simple work, like collecting the files that import a module. Add `model: haiku` to the frontmatter. Haiku is a good fit for subagents doing simple jobs and costs a lot less per request. The main session can stay on the default Opus, which handles most coding well, or use Sonnet, which costs less on routine work. (`/model fable` selects Claude Fable 5.2.)

*Comment 2.* Ask for a short summary back. Keeping long output out of the main conversation is one reason to use a subagent, and a pile of detailed results would fill the context anyway.

**`.claude/agents/reviewer.md`**

*Comment 3.* The submitted draft only asked the reviewer in prose not to edit files. Restrict its tools instead, because Claude Code enforces a tool list while a prompt is just a request:

```markdown
---
name: reviewer
description: Reviews changed files against the spec they were built from. Use after implementing a feature, before opening the PR.
tools: Read, Grep, Glob
---
You're reviewing code you didn't write. Compare the changed files against the spec you're given,
check that every requirement is implemented and the listed edge cases have tests,
and report only the gaps that affect correctness. Skip style.
```

This version uses two subagent strengths: it has fewer tools than the main session, and it has not seen how the code was written. The remaining strength is running independent work in parallel. To try it, prompt `have the reviewer compare the rate limiter against SPEC.md`, and the gaps return to your session for Claude to fix.